"Who cut off our integration?" a backend developer asks after an app stops receiving new tokens overnight. Everyone on the team says they touched nothing.

The `reason` field in the Claude API's compliance activity feed can settle it. The developer queries `GET /v1/compliance/activities` for the `platform_oauth_connection_revoked` activity, which records the revocation of an OAuth connection, the consent given to an OAuth app. If `reason` is `"refresh_token_reused"`, a refresh token issued through that connection was presented after it had already been replaced or revoked. No person acted in this case, so the record's `actor` is a system actor rather than a teammate.

```json
{
  "type": "platform_oauth_connection_revoked",
  "reason": "refresh_token_reused"
}
```

Such a record points the developer toward whatever presented the outdated refresh token.